# Questions and answers: which seat types does my Claude Enterprise organization have?

**Where do seat types appear?**
They are shown in **Organization settings > Members**. Admins and above can also reassign a member's seat type on that page.

**What do new Enterprise customers get?**
All new Claude Enterprise plans, apart from HIPAA-ready organizations, use a single seat type, the Enterprise seat. On these usage-based plans the seat has a per-user monthly price that is billed annually.

**Does a developer need a different seat for Claude Code?**
Not on the single-seat model. The Enterprise seat includes Claude Code along with Claude on web, desktop and mobile.

**Why does my Members page list Chat and Chat + Claude Code?**
There are two possible reasons. The organization may have been provisioned before the transition to the single Enterprise seat, which makes it a legacy plan. Or it may be a HIPAA-ready Enterprise organization, which is provisioned with those two separate seat types and is not eligible for the single Enterprise seat billing model.

**What do Standard and Premium mean?**
Those are the seat types of the older seat-based Enterprise plans, the other legacy arrangement.

**Can a new contract include Chat-only, Standard or Premium seats?**
No. They are no longer available for new contracts, with HIPAA-ready organizations as the exception for Chat and Chat + Claude Code seats.

**What happens to a legacy plan?**
Both legacy plan types transition to the single Enterprise seat at their next renewal. A HIPAA-ready organization keeps its separate Chat and Chat + Claude Code seat types.